**Q: Every tool in my MCP server repeats the same HTTP call and the same error messages. How does Anthropic's TypeScript example avoid that?**

The complete example in the Node/TypeScript MCP guide of Anthropic's mcp-builder skill (anthropics/skills, for projects already on v1 of `@modelcontextprotocol/sdk`) puts that logic in two shared helpers. The generic `makeApiRequest<T>` calls axios with `timeout: 30000` (milliseconds) and sets both `Content-Type` and `Accept` to `application/json`. `handleApiError` turns an error into a message string. It maps status 404 to resource not found, 403 to permission denied and 429 to rate limit exceeded. When there is no response and the code is `ECONNABORTED`, it returns "Error: Request timed out. Please try again." The example also sets `const CHARACTER_LIMIT = 25000;`, which the guide describes as the maximum response size in characters.